Dated model IDs for Claude Haiku 4.5 appear on three cloud platforms, each with its own format:

- Amazon Bedrock (bedrock-runtime): `global.anthropic.claude-haiku-4-5-20251001-v1:0`
- Claude Models on Google Cloud (Google managed): `claude-haiku-4-5@20251001`
- Claude Models on Google Cloud (Anthropic managed): `claude-haiku-4-5-20251001`

All three contain `20251001`. The Anthropic managed ID is the same string as the model's ID on the Claude API.